**Which fields do I change to detach a bucket through the Admin API?**

*I set `safeguards_storage` to `internal` and thought I was finished. A colleague says Transcripts may still land in our bucket. Is there a second field?*

Yes. With Enterprise Frontier Safeguards (EFS, in beta), a workspace has two storage fields that can name your customer-owned bucket: `safeguards_storage` and `transcripts_storage`. Each one that names it must become type `internal`, and one request can change both. In Python:

```python
import anthropic

client = anthropic.Anthropic()

client.beta.organization.workspaces.update(
    "wrkspc_01AbCdEfGhJkLmNpQrStUvWx",
    inference_data_privacy={
        "safeguards_storage": {"type": "internal"},
        "transcripts_storage": {"type": "internal"},
        "human_review": {"type": "enabled"},
    },
    betas=["efs-2026-10-01"],
)
```

When both fields are `internal`, that workspace stops sending Transcripts and Safety Case files to your bucket. The `human_review` setting is included because a detach that leaves Anthropic Human Review off can be refused.